**Should `claude_project` be my project's name?**

*I'm adapting a tag example for the Usage and Cost Analytics API. Which parts are placeholders, and why do I see both `tags.` and `tags[`?*

Only the key and value are placeholders; `claude_project` stays exactly as written. The two prefixes do different jobs in this beta feature (header `analytics-usage-cost-2026-08-24`):

```
group_by[]=tags.claude_project[cost_code]
tags[claude_project][cost_code][]=CC-4410
```

The first line, starting with `tags.`, is a group-by value that returns one row per tag value. The second, starting with `tags[`, is a filter that narrows the report to `CC-4410`. They also differ in what reaches request logs. The filter exposes key and value in the URL. Grouping leaves the value out, still shows the key, and has to fit the limits on grouping by project tag.